# Email to a teammate: our Claude Opus 4.8 fast mode requests

**Subject: `speed: "fast"` on `claude-opus-4-8` needs a new home**

Hi Tomas,

Our summarizer still sends Messages API requests containing these two fields:

```json
{
  "model": "claude-opus-4-8",
  "speed": "fast"
}
```

Anthropic deprecated fast mode for Claude Opus 4.8 on October 30, 2026 and set removal for November 30, 2026. The notice said that after removal this combination would return an error. The migration target it named for anyone who wants to keep fast mode was Claude Opus 5.5, so that is the direct path.

You asked whether we should look at Claude Fable 5.2 (`claude-fable-5-2`) instead. It launched on November 9, 2026 for demanding reasoning and long-horizon agentic work, priced at $8 USD per million input tokens (MTok) and $40 USD per MTok of output. A month with 3 MTok in and 0.5 MTok out would come to $24 plus $20, or $44, at those rates. Fast mode for it launched the same day with output up to 2.5x faster, but at premium pricing, so $44 is not the fast mode figure.

Two cautions. First, the model and its fast mode had different platform lists. Claude Fable 5.2 itself was offered on the Claude API, Amazon Bedrock (`bedrock-runtime`), Claude Platform on AWS, Claude Models on Google Cloud (Anthropic managed and Google managed), and Claude in Microsoft Foundry. Fast mode was listed for Messages API requests on the Claude API, both Google Cloud offerings, and Microsoft Foundry as a separate deployment. Second, the model required 30-day data retention and was unavailable under zero data retention unless Anthropic expressly authorized it.

Can you pick one by Friday?

Ines